**Specification: a pre-flight validator for Claude batch requests**

*Purpose.* This TypeScript module inspects a list of requests before it is passed to `client.messages.batches.create({ requests })` in `@anthropic-ai/sdk`. It encodes the rules of the Message Batches API, the asynchronous route for Claude Messages API requests.

*Rule 1, structure.* Every entry carries a `custom_id` (the caller's label for that request) and a `params` object beside it. `model`, `max_tokens` and `messages` belong inside `params` and are given once per request. A conforming entry looks like this:

```typescript
{
  custom_id: "request-2",
  params: {
    model: "claude-opus-5-6",
    max_tokens: 16000,
    messages: [
      { role: "user", content: "Explain quantum computing basics" },
    ],
  },
}
```

*Rule 2, size.* A single batch may contain up to 100,000 requests or 256 MB. The validator checks both measures and asks the caller to split any list that exceeds either.

*Rule 3, disallowed settings.* The validator rejects a request that sets `stream`, because batches offer no streaming. It also rejects `speed`, `fallbacks` and `max_tokens: 0`, none of which a batch request can set.

*Rule 4, tools.* Tools as such pass the check, and so do vision and caching, since batches support most Messages API features. Async tools are the exception. A request that uses the wait tool, or that puts `status` on a `tool_result`, is rejected.

*Rule 5, collection deadline.* Results are available for 29 days, counted from the creation of the batch. The validator warns when the caller's planned collection date falls beyond that window.

*Output.* The module returns one finding per violation, labeled with the rule number and, where it applies, the `custom_id` of the offending request.